Some Claude API responses, non-JSON data for example, are not necessarily meant to be parsed. The Anthropic C# SDK has methods that return such content as a binary response. A file download shows the pattern: set `FileID` on a `FileDownloadParams` object, found in `Anthropic.Models.Files`, and await `client.Files.Download`. The value that comes back from methods of this kind is an `HttpResponse`.

```csharp
using Anthropic;
using Anthropic.Models.Files;

AnthropicClient client = new();

FileDownloadParams download = new() { FileID = "file_id" };
var binaryResponse = await client.Files.Download(download); // HttpResponse
```